**The first host's role in MCP tunnel certificate renewal**

The first host is where a Docker Compose install of a Claude Enterprise MCP tunnel runs the setup component's renewal steps for an expired or unrenewed server certificate; Helm installs run them in the cluster. Those steps apply only if the setup component issues the certificate, and a failed last setup run must be repeated beforehand. Added hosts never renew: renew on the first host if its certificate needs it, then copy the new one over. Anyone issuing their own certificate renews it themselves.